Software that enters a Zoom meeting programmatically, captures its media, processes live media or transcripts, or responds to session data while the meeting is running falls under one skill in the Zoom plugin for Claude. A project that ties Zoom's Meeting SDK and RTMS to backend services belongs there too. That skill is `build-zoom-bot`, invoked as the `/build-zoom-bot` slash workflow and published in Anthropic's `anthropics/knowledge-work-plugins` repository on GitHub.